**Are there Slack conversations that the Claude Tag removal endpoint just won't delete?**

Yes. The Claude API's Remove Slack Channel endpoint (beta, `DELETE /v1/organizations/claude_tag/slack_channels/{id}`) answers with HTTP 400 when the target is a group direct message. It also returns 400 for a channel that holds configuration this API does not manage.

Both cases are separate from the other 400 you may see, `slack_channel_enabled`, which appears while `enabled` resolves to `true` for the channel and is handled by setting `enabled` to `false` first. If a removal gets a 400 and the channel is already disabled, check whether it is a group direct message or carries configuration outside this API's management.